“We want to create a world where you can build an entire project with AI and be confident it’s secure and functional.” This aim names two properties, security and working functionality, for a project built entirely with AI. It was given as the goal behind an open-source Model Context Protocol (MCP) tool through which AI assistants, Claude among them, check the code they write for vulnerabilities ahead of delivery. The tool comes from the cybersecurity company Semgrep, and the speaker was Semgrep Staff Engineer Bence Nagy.